For a fold angle that lies between an iPhone Duo's preset poses, Claude Code Desktop's iOS Simulator pane (macOS, public beta) offers a slider that stays hidden until needed. It appears above the pose buttons when the pointer moves over them, and dragging it changes the angle. If one of the presets is enough, click the matching pose button beside the rotate button instead: **Closed**, **Half open**, or **Open**. Using an iPhone Duo simulator at all takes Xcode 27.1 or later plus Claude Desktop v4.29.0 or later.